**Prompt caching on Claude Opus 5.6 starts at a lower length**

Prompt caching has a minimum cacheable prompt, the length a prompt must reach before it can be cached. For Claude Opus 5.6 that length is 512 tokens. Claude Sonnet 5 requires 1,024, twice as many, and 512 is also lower than the minimum on Claude Opus 4.8, 4.7, 4.6, 4.5 and 4.1. After migrating from any of these models, shorter prompts can be cached with no code change.